**I'm building on the Zoom Video SDK for Linux. Is chat only meant for people messaging each other, or can my bot use it for something else?**

Your bot can use it too. The Linux chat example in the Zoom Video SDK skill, part of the partner-built Zoom plugin for Claude in the anthropics/knowledge-work-plugins repository on GitHub, recommends chat for three needs:

- bot commands
- status updates
- a control channel for media pipelines

The example also says when the pattern applies: use it when chat acts as a lightweight control or status channel around your media workflow. In that arrangement, the media workflow is the main job, and chat sits alongside it to carry commands and report status.